**Plugin list of claude-tag-plugins**

Anthropic's claude-tag-plugins repository, which supplies plugins for the @claude agent (Claude Tag), lists 19 plugins. In alphabetical order they are asana, bigquery, claude-tag-data-viz, claude-tag-oncall, claude-tag-troubleshoot, confluence, datadog, enterprise-search, google-drive, grafana, hubspot, jira, linear, notion, pagerduty, redshift, salesforce, sentry and snowflake. Three of the names begin with the prefix `claude-tag-`.